**Q: What are the exact commands to load a self-hosted Claude Managed Agents backup on Kubernetes, and how do I retry if it fails?**

As a database administrator, connect to the `postgres` database and create a second database. Take `<database>` and `<role>` from your deployment's connection string.

```sql
CREATE DATABASE <database>_restored OWNER <role>;
```

Next, decrypt the backup and pipe it into `pg_restore`, whose major version must match your database server's. Use your own paths for the key and backup, and a connection string that targets `<database>_restored`.

```bash
age -d -i cma-backup.agekey cma_server-<old-version>.dump.age \
  | PGSSLMODE=require pg_restore -d '<connection-string-for-restored-database>' --no-owner --exit-on-error
```

If an error appears, resolve what caused it, remove the second database with `DROP DATABASE <database>_restored;`, and then redo both the create and the load.